An engineering lead wonders which words in his team's tickets will make legal's daily scan treat a feature as artificial intelligence. His company uses the launch-watcher agent from Anthropic's claude-for-legal product-legal plugin, which has a list of AI governance trigger keywords.

The list includes "AI", "ML", "model", "LLM", "GPT", "Claude", "Gemini" and "Copilot"; "machine learning", "neural" and "algorithm"; "generated", "generative" and "synthesized"; "recommendation", "prediction", "scoring" and "classification"; and "fine-tun", "train" and "embeddings". AI vendor names count too, such as OpenAI, Anthropic, Google AI, Cohere, Mistral or similar.

Some words are conditional. "Automated" or "auto-" counts when combined with a decision or action, and "personalized" or "intelligent" count in feature descriptions. A ticket about lead scoring would therefore match on "scoring".